Each customer of a résumé feedback service pays a flat fee, so the founder wants a hard ceiling on what one session can spend, even when the agent fans out to many workers. Claude Managed Agents (beta, header `managed-agents-2026-04-01`) has a session budget that caps the session's spend, including workflow runs, the background executions of dynamic workflows (`multiagent_20261001` type, not on Amazon Bedrock).

Timing matters: the budget has to be set when the session is created, and it can't be added to an existing session. The amount is expressed in cents, so "500" means $5. When the session reaches the budget, its runs pause. Raising or removing the budget resumes the runs that it paused, with one exception: a run that an interrupt also paused doesn't resume from the budget change.